Early starts, cached repeats and timeouts join concurrent execution as ways to shrink the time a Claude API agent spends on slow tools between model calls. An early start launches an independent read-only tool call as soon as that call finishes streaming. Async tools cover a further case, the custom tool that takes minutes, and their output must be handled safely. Take care with any tool that has side effects or must run in order, and leave near-instant tools alone.